When a Claude API call made through the Anthropic TypeScript SDK fails, you often want the HTTP status or a header such as `retry-after`. Those values are on the caught error itself: `err.status` gives the status and `err.headers?.get("retry-after")` reads the header. Expect `undefined` for `status` and `headers` alike in cases where no response came back. The error carrying these properties is a subclass of `Anthropic.APIError`, which the SDK raises for connection failures as well as for 4xx and 5xx responses.